**Trying a tool connection with no real project yet**

A bootcamp student named Wen wants to practice hooking Claude Code up to an outside tool over the weekend. She has no codebase of her own and has been looking for a sample repository to clone first.

She can skip the cloning. Outside tools reach Claude Code through MCP (Model Context Protocol) servers, and connecting one with the Claude Code CLI has two prerequisites. Claude Code must be installed and authenticated, and a terminal must be open in a project directory. Any directory qualifies, even an empty one. Wen can create a blank folder, open her terminal in it, and register the hosted Claude Code documentation server, which needs no authentication:

```bash
claude mcp add --transport http claude-code-docs https://code.claude.com/docs/mcp
```

By default the server is registered for that project only, so it won't be active when she starts Claude Code in another project.